Which geography serves the model requests of a Claude Managed Agents session depends on how the agent and session were set up. If nothing is pinned on the agent, each request uses the workspace's default inference geo. To fix the location for an agent's sessions, a developer adds `inference_geo` to that agent's model configuration, and a session that needs a different geography can override the pinned value at session creation.